Three kinds of mismatch fail when worksheets are compared against the teacher plan in Anthropic's `k12-lesson-differentiation` skill (k12-teacher-skills repository): a printed task the plan never names, a named scaffold the worksheet does not print, and a plan line naming a task or organizer that no tier document prints. To pass, a tier's Worksheet tasks line has to list every printed problem, extension sub-part, tier-only item, exit ticket, "If you finish early" and "Reflect" task along with its scaffold, as in "P1 (tape diagram + sentence support)". This comparison is the tier-to-plan direction of check O6.